Twelve tools appear in the Claude marketplace listing for a plugin that creates polls, surveys and standups within Claude. Three have draft in their names: `draft_polly`, `get_draft` and `cancel_draft`. Another group is `create_polly`, `update_polly`, `close_polly` and `reopen_polly`. The remaining five are `get_polly`, `get_polly_results`, `list_pollys`, `search_templates` and `send_reminder`. All twelve come with Polly, the team engagement and participation plugin for Claude.